**How to add CIMD auth to an MCP server for Claude**

CIMD stands for Client ID Metadata Document. The MCP host publishes its client metadata at an HTTPS URL and presents that URL as its `client_id`. Your authorization server fetches the document, validates it and continues with the auth-code flow, so you need neither a registration endpoint nor stored client records. MCP spec 2025-11-25 promoted CIMD to SHOULD (preferred). These steps follow the auth reference in the `build-mcp-server` skill of Anthropic's mcp-server-dev plugin.

1. Check the SDK before hand-rolling anything. The `@modelcontextprotocol/sdk/server/auth` module ships `mcpAuthRouter()`, an Express router for the full OAuth authorization server surface (metadata, authorize, token); `bearerAuth`, middleware that validates bearer tokens against your verifier; and `proxyProvider`, which forwards auth to an upstream identity provider (IdP).
2. Serve OAuth Authorization Server Metadata (RFC 8414) at `/.well-known/oauth-authorization-server`, with `client_id_metadata_document_supported: true`.
3. Serve an MCP protected-resource metadata document that points at the metadata from step 2.
4. At authorize time, fetch the `client_id` as an HTTPS URL, validate the client metadata it returns, and proceed.
5. Validate bearer tokens on incoming `/mcp` requests. The spec requires (MUST) an audience check under RFC 8707: confirm that the token was minted for this server, and reject one issued for another service even when its signature checks out.
6. If the server calls another service, exchange the token or use the server's own credentials. Token passthrough, meaning accepting a token and forwarding it upstream, is explicitly forbidden.

Claude's MCP client has a single callback URL for every surface, `https://claude.ai/api/mcp/auth_callback`.